**Q: Our claude.ai Projects are tagged with cost codes. Can the Claude API group spend by those, and will it use up my five dimensions?**

Yes, and no. On the beta endpoint `GET /v1/organizations/analytics/cost`, `group_by[]` takes Project tags as `tags.claude_project[<key>]`, such as `tags.claude_project[cost_code]`, and also `tags.claude_apps[<key>]` tags. The two kinds share a limit of 5 tags, which don't count toward the 5 dimensions.

Several restrictions apply:

- With `time_bucket_width` "1h" or "1m", only 1 tag is allowed.
- Tag grouping cannot be combined with `group_by[]=rbac_group_id` or the `rbac_group_ids[]` filter.
- The request gets a 400 for a parent organization's API key, or where the organization can't use these tags.